**List Slack Workspaces (Claude Tag, Anthropic beta API)**

List Slack Workspaces returns the set-up Slack workspaces that the organization owns, newest first by `created_at`.

```
GET /v1/organizations/claude_tag/slack_workspaces
```

Passing `slack_workspace_id` looks up a single workspace by its Slack identifier. In that case `data` holds the workspace, or is empty when the workspace is not set up. A workspace of a Slack Enterprise Grid that the organization has connected returns 404 until it is set up.